**Q: My guess is that a trading firm like Optiver would still put correctness ahead of launch speed when connecting to an exchange, even with AI agents involved. Right?**

That's right. Delay did cost Optiver something, because the firm can't quote on an exchange until its systems are connected to it. An error in the connection, however, can send unintended orders to market. Anthropic's case study on Optiver's use of Claude Code says the firm therefore treated getting a connection right as more important than getting it live sooner. Safety and accuracy come first in a regulated, competitive market, so any faster process had to clear the same quality bar as the existing one.